A helpdesk lookup tool lets an investigator paste a conversation ID to see who ran it and when. The developer first scans the whole listing for a match, then labels every miss "never existed."

Claude Enterprise organizations can fetch one local session directly through the Compliance API:

```
GET /v1/compliance/apps/sessions/local/{session_id}
```

The response is the session object the list endpoint returns, with no envelope around it and no transcript. A malformed ID produces 400 Bad Request.

The "never existed" label is unsafe, because one 404 Not Found covers four situations without saying which:

* The session belongs to an organization the key cannot read, including one under another parent organization.
* No such session exists.
* Zero data retention is in effect for it.
* All its calls have aged past retention.

A neutral message such as "not retrievable" fits all four.